**Post-incident review: a memory cleanup script that kept failing**

*Context.* An agent built on Claude Managed Agents (beta, header `managed-agents-2026-04-01`) ran a cleanup script inside a `limited` cloud sandbox, meaning a sandbox with restricted network access. The script called the Claude API to delete outdated memories from a memory store.

*Symptom.* Every delete request came back with a 403 whose message started with `Requests sent from a sandbox with restricted network access are not allowed to create, change or delete memory stores or memories.`

*What the team tried*

1. **Checking the API key.** The key was valid, which settled nothing. Restricted calls from a `limited` sandbox fail with 400 or 403 even with a good key, and file uploads and downloads can fail with 404.
2. **Adding hostnames to `allowed_hosts`.** The error stayed the same. The Claude API produced the rejection, and the environment's host list has no influence over it. The same holds for the field's other spellings, `allowedHosts` in Java and PHP and `AllowedHosts` in C# and Go.
3. **Considering `unrestricted` networking.** An engineer pointed out that some restriction messages close by recommending a sandbox with full or unrestricted network access. The team declined, because under `unrestricted` networking anything in the sandbox is able to leave it.

*Cause.* The message is the one returned for memory store, memory, or memory version requests that make a change. It does not cover requests rejected because another organization owns the key, which have their own wording.

*Resolution.* The delete calls were moved out of the sandbox, and the environment kept its `limited` networking.